**Q: Okay, so I've attached a memory store to my Claude Managed Agents session. How does the agent actually get at what's in it? Is there some special memory tool I need to turn on?**

The agent uses its normal file tools, so the agent toolset is required. At runtime each memory store is mounted as its own directory under `/mnt/memory/`, named with a slug of the store name. A store called "Demo Memory" appears at `/mnt/memory/demo-memory/`. The exact path is given by `mount_path` on the session's resource.

A mount note is added to the system prompt automatically. When the agent writes to the store, the writes sync back across sessions that share it.